**Requiring a sandbox through an SSH host's own settings**

Settings on an SSH host can require a sandbox, although they then also apply outside SSH sessions. That route matters for Claude Desktop on 3P in two cases where the app's own control falls short. On a host whose launcher locates Claude Code, the app's warn-or-refuse setting does nothing. On a host whose managed settings replace the administrator's, that setting works only when those host settings turn a sandbox on. The app key subject to both limits is `sshHostSandboxUnavailable`, which governs sessions on hosts where the sandbox cannot start.